A hospital archivist is short of shelf space and asks a protocol writer how long boxes from an upcoming trial will need to be kept.

The clinical-trial-protocol skill in Anthropic's anthropics/healthcare repository gives these study record retention periods for protocol Section 10.9:

- Under ICH-GCP (good clinical practice), the minimum is 2 years after the last approval of a marketing application, or longer per local regulations.
- For devices under FDA rule 21 CFR 812.140, the period is 2 years after the investigation is terminated or concluded.
- For drugs under FDA rule 21 CFR 312.62, the period is 2 years after the marketing application is approved or 2 years after the IND (investigational new drug application) is closed.

The archivist's planning figure is likely to be longer. According to the skill, the sponsor specifies the exact retention period, typically 15-25 years.